`tokenCheck`, the Express middleware in the Zoom plugin's S2S (Server-to-Server) OAuth with Redis example, starts every run by looking in the cache:

```javascript
let token = await redis.get('access_token');

// Redis returns null if key doesn't exist
if (!token) {
```

A missing key yields null, and only in that case does the middleware call `getToken()` to request a new access token from Zoom and then `setToken` to store it in Redis. A cached token is used as found.